Running the same command once per Claude API resource starts with a list of identifiers, one to a line and with nothing around them, so that `xargs` can consume it. List endpoints in Anthropic's `ant` CLI produce this without `jq`. The pipeline below prints the versions of each Claude Managed Agents agent (beta):

```sh
ant beta:agents list --transform id -r \
  | xargs -I{} ant beta:agents:versions list --agent-id {}
```

The bare-ID output comes from adding `--transform id -r` to the list call.